A request that lists user profiles on the Claude API can state an API version, name beta values, and carry a workspace ID, all through headers, and each of the three is optional on the beta endpoint `GET /v1/user_profiles`. The version travels in `anthropic-version`, the betas in `anthropic-beta`, and the workspace ID in `anthropic-workspace-id`. The curl example for Claude Platform on AWS sends the last of these as `anthropic-workspace-id: $ANTHROPIC_AWS_WORKSPACE_ID`.